With a five-line inquiry due tomorrow, a shop owner wants Claude to finish the part models and sign them off so pricing can begin without his estimator.

The rfq-to-quote skill in the Claude for Manufacturing plugin does not allow that shortcut. Its design step, step 7, outputs one geometry estimate per line of the inquiry, following the contract in `shared/contracts/geometry-estimate.md`. Each estimate is always emitted as a draft:

```
approval.status: draft
```

The skill never marks an estimate confirmed. That decision belongs to Gate 3, the review point where an estimator turns the draft into something that hours can be derived from. Every geometry path stops there. The owner will get draft estimates, and an estimator still has to review them at Gate 3 before hours can be derived from them.